Keeping `sdkSecret` off clients is a rule for Zoom Video SDK apps: the value stays on the server, and the server is where the signature has to be generated. The partner-built Zoom plugin for Claude gives this guidance in its video-sdk skill, under the heading "Signatures (Common Failure Point)" in the reference "Forum-Derived Top Questions (Video SDK)".